**Q: No errors in our logs, so every fallback credit retry got its discount, correct? We use best-effort retries.**

That conclusion doesn't hold. Fallback credit is the Claude Platform beta (header `fallback-credit-2026-07-01`) in which a credit token from a refusal lowers the caching cost of a retry on another model. A best-effort retry succeeds even when the token fails, and it is then billed at the normal price. A clean error log can therefore hide full-price retries. Record this field from each retry response to find the cause of a failed token:

```
usage.fallback_credit.status.reason
```

Watching it matters for spend, because a retry that was served at the normal price is never credited later.